A microbiologist applying for a fellowship has mapped one exact sequence of experiments and feels uneasy, because a single bad result early on would end the plan. The Intuition Pumps skill in Anthropic's bio-research plugin offers a different way to view her choice, in a principle called "Think in Ensembles." It says a scientist is picking a family of possible projects, not a singular path, and that flexibility is therefore essential. The skill's workflow gives her practical ways to apply this. It has Claude help the user separate what must remain constant from what can be flexible if obstacles arise, sketch a Plan B in case the primary approach fails, and ask whether the project can be designed to succeed regardless of outcome.